January has arrived, the holiday giving drive is over, and Amara, the office manager at a neighborhood health charity, has a board meeting coming up. Last year she spent a weekend turning donation totals into slides by hand, and the trustees only wanted a brief overview.

Claude Cowork covers this closing step in the Claude Academy tutorial "Plan a year-end campaign with Claude." Once the campaign in the tutorial's example has ended, the operations lead who ran it on five hours a week gets a short board deck, a brief slide presentation for the organization's board, built from the campaign results. Amara can take the same route: bring her campaign's results to Claude Cowork and ask Claude for a short deck for the board based on them.